**Q: I thought every Amazon Redshift Data API action shared one request rate, and that I could get it raised. Is that how it works?**

No on both counts. The rate differs by action, and the `redshift-api` skill reference in Anthropic's claude-tag-plugins repository marks these API rate limits as non-adjustable. In TPS, they are:

- `DescribeStatement`: 100
- `ExecuteStatement`: 30
- `GetStatementResult`: 20
- `BatchExecuteStatement`: 20
- All other actions: 3

The lowest figure therefore covers every action not named above, including `CancelStatement`, `ListStatements` and catalog actions such as `ListTables` and `DescribeTable`, while checking a statement's status with `DescribeStatement` has the highest allowance.